After updating Claude Code, Noor noticed that the rhythm of its output had changed. She teaches programming and listens to her terminal in screen reader mode, Claude Code's flat-text output without decorative borders or animations. Lines used to come with a tiny gap before them, and she preferred that.

The gap is governed by the environment variable `CLAUDE_AX_PREPARK_MS`: in screen reader mode, it is the number of milliseconds Claude Code waits before writing a new or changed line. Before v2.1.287 the default was `50`. The default is now `0`, so Claude Code doesn't wait. Noor restores the earlier value in her shell:

```bash
export CLAUDE_AX_PREPARK_MS="50"
claude
```

She can go higher, but Claude Code caps the wait at `5000`. The variable is ignored in project and local settings, and it needs Claude Code v2.1.233 or later.